**Effort levels: `low`, `medium`, `high`, `xhigh`, `max`**

`effort`, the field in a Claude Managed Agents agent's `model` config object that sets how hard Claude works on each inference call, has five levels on the beta Create Agent endpoint (`POST /v1/agents`):

- `low` favors latency over reasoning depth.
- `medium` balances latency and reasoning depth.
- `high` favors reasoning depth.
- `xhigh` is extra-high effort, and not all models accept it.
- `max` is maximum effort and favors reasoning depth over latency.